**Q: So I'm putting together a little plugin that drops email templates into the Zoom Mail compose window. What rules does the HTML I insert have to follow?**

It has to comply with Tiptap specifications. That requirement comes from the Zoom Mail reference in the Zoom plugin, a partner-built Claude plugin in the anthropics/knowledge-work-plugins repository, and it applies to HTML that a Zoom Apps SDK mail plugin inserts into the Zoom Mail editor. The insertion method is `insertContentToMailActiveEditor`, which adds content to the active mail composer and takes the markup in an `html` property:

```javascript
let sdk = window.zoomSdk;

await sdk.insertContentToMailActiveEditor({
  html: '<p>This content will be inserted into the email body.</p>'
});
```

The reference's setup code lists `insertContentToMailActiveEditor` under `capabilities` in `sdk.config`, and the call works only in the Mail tab.